Capturing the unique workflows of every fintech and bank was a long-standing scaling challenge for Parcha, and it restricted which kinds of customers the due diligence company could take on. CTO Miguel Rios Berrios said the product "can now adapt to each of our customers' unique needs on the fly, without the need to use a complex workflow editor." He attributed that change to adding the Claude Agent SDK to the platform.